A `ConfigChange` hook in Claude Code, which can block the reload after a configuration file changes, blocks silently. The `reason` field in its JSON output is accepted but never shown, and stderr from an exit with code 2 isn't shown either. Neither you nor Claude sees a message, and the only trace is a line that Claude Code writes to the debug log. From the hook's JSON output, Claude Code acts on the blocking decision and discards `systemMessage` and `continue`.